**Q: If I count zero `anthropic_access` events for the month, can I report that nobody at Anthropic saw any of our organization's data?**

That claim is broader than the record supports. Access Transparency on Claude Platform gives you an `anthropic_access` event each time a person at Anthropic views your data, so each view yields its own entry. The event appears only where Access Transparency covers the access, though, and the feature does not cover every piece of data in your organization.

A count of zero therefore speaks only for the covered data. Before you word the report, check what Access Transparency covers and what it leaves out, and limit the statement to that scope.